Students use a guitar-practice app to ask Claude for exercises, and the developer is registering each student with Anthropic so their requests can be told apart. Her first test call to `POST /v1/user_profiles` carried only this body:

```json
{
  "metadata": {
    "plan": "pro"
  }
}
```

Afterward she realized that she never set `access_type`, and she wonders what kind of record she created.

On Claude Platform that record is a user profile, which attributes Claude API requests to one end customer. A create request with no `access_type` produces an `application` user profile, the type intended for end customers who use your product. Guitar students typing into her app match that description, so the default suits them. The same default applies to an empty `{}` body, because it also lacks `access_type`. She can send the returned `uprof_` ID on that student's requests.